**Matching the refresh step to your Foundry credential**

How you recover from a 401 or 403 on Microsoft Foundry depends on the credential Claude Code was given. An API key in `ANTHROPIC_FOUNDRY_API_KEY` gets rotated. A token in `ANTHROPIC_FOUNDRY_AUTH_TOKEN` gets replaced by a newly minted one. The default Microsoft Entra credential chain can sign in again after you run `az login`. When the credential turns out to be current, check the identity's access to the Foundry resource in Azure RBAC. Credentials managed by the launching app are the exception and need a retry or an administrator. Claude Code names this error `Microsoft Foundry authentication failed`.